**The `--dry-run` and `-v` flags on `ant apply`**

`--dry-run` combined with `-v` makes `ant apply` print its plan with every field and change nothing. `ant apply` is the Anthropic CLI command that creates or updates Managed Agents resources from repo files, and it requires `ant` 2.18.0 or later. The flags come with the same file arguments that the real run would take, here an agent definition and an environment definition:

```sh
ant apply --dry-run -v agents/summarizer.md environments/cloud.yaml
```